**Web search behind a proxy that requires sign-in**

No prompt for a proxy username and password exists in Claude Desktop on a third-party provider (3P). This matters for web search on networks whose proxy demands authentication, with NTLM as one example, and such networks call for additional testing. Two approaches are available. One is a remote MCP search server that the organization hosts itself. The other, which some setups may need, is a local forwarding proxy on every device that handles sign-in to the organization's proxy.